After a staggered upgrade, an engineering manager wants to split her usage charts by which release of Claude Code each person was running, and also by where each session was started. Neither detail appears in the data, and she is about to send around a spreadsheet asking people to fill in their version by hand.

Both details are available but switched off. Claude Code excludes the session entrypoint and the Claude Code version from OpenTelemetry metric and event attributes by default. Setting `OTEL_METRICS_INCLUDE_VERSION` to `true` adds the version, and setting `OTEL_METRICS_INCLUDE_ENTRYPOINT` to `true` adds the entrypoint. These variables take the value `true`. Under the `env` key of a `settings.json` file they apply however `claude` was launched, though OpenTelemetry monitoring reads its variables at startup and needs a relaunch:

```json
{
  "env": {
    "OTEL_METRICS_INCLUDE_VERSION": "true",
    "OTEL_METRICS_INCLUDE_ENTRYPOINT": "true"
  }
}
```